Escalation to Core Maintainers is the route that SEP-2484, a Model Context Protocol (MCP) proposal created 2026-03-27, provides for fundamental conformance test disputes, where the disputing party and conformance maintainers cannot agree on what the spec means. Either side may escalate unilaterally for a ruling, although joint escalation is preferred. A sponsor whose scenario PR is blocked on non-technical grounds can use the same path. Most disputes end earlier, in normal issue triage: the test is fixed, the spec is clarified, or the dispute is closed with rationale.